**Q: A colleague told me Claude Desktop keeps requests going to Claude even when someone gets a setting wrong, GovCloud included. True?**

Your colleague is right. Claude Desktop on AWS, Google Cloud, and Microsoft Foundry includes a feature that Anthropic calls a model guard. According to Anthropic's announcement of June 22, 2026, the model guard keeps routing on Claude even if a setting is misconfigured, and this includes GovCloud. Anthropic lists it among the deployment controls, next to the pre-rollout checks that let admins confirm which Claude models their provider serves.